# Why the HTTP method is a poor guide to the IAM action on Claude Platform on AWS

Claude Platform on AWS authorizes each API route through an AWS IAM action prefixed `aws-external-anthropic`. It is tempting to read `POST` as "Create" and `DELETE` as "Delete", but several resources break that pattern.

Message batches show both the rule and an exception. `POST /v1/messages/batches` is `CreateBatchInference`, `GET /v1/messages/batches` is `ListBatchInferences`, and `DELETE /v1/messages/batches/{id}` is `DeleteBatchInference`. Reading one batch is `GetBatchInference`. Cancelling is also a `POST`, sent to `/v1/messages/batches/{id}/cancel`, yet its action is `CancelBatchInference`.

Skills depart further. Adding a version with `POST /v1/skills/{id}/versions` and removing one with `DELETE /v1/skills/{id}/versions/{version}` both count as `UpdateSkill`. Denying `aws-external-anthropic:Create*` therefore leaves version creation open, and denying `aws-external-anthropic:Delete*` leaves version deletion open. Only a deny on `CreateSkill` (`POST /v1/skills`), `UpdateSkill` and `DeleteSkill` (`DELETE /v1/skills/{id}`) together closes every skill write.

Agents have three write routes, all of them `POST`, and each has its own action: `/v1/agents` is `CreateAgent`, `/v1/agents/{id}` is `UpdateAgent`, and `/v1/agents/{id}/archive` is `ArchiveAgent`. An agent cannot be hard deleted, so archiving is the only way to retire one, and a `Delete*` deny does not touch it. All three actions must be denied to stop agent writes.

Sessions gather many differently shaped routes under `UpdateSession`: `POST /v1/sessions/{id}`, `POST /v1/sessions/{id}/events`, the two `POST` routes that add or change resources, `DELETE /v1/sessions/{id}/resources/{id}`, and `POST /v1/sessions/{id}/threads/{id}/archive`. One of these is a `DELETE` and another ends in `/archive`, yet denying `Create*`, `Delete*` or `Archive*` blocks none of them.